**Keeping the same effort level after moving to Claude Opus 5.6**

A request can succeed after a model change and still run one effort level below where it ran before. This happens when code that never specified effort moves to Claude Opus 5.6 from Claude Opus 5, 4.8, 4.7, 4.6 or 4.5, or from Claude Sonnet 5.5 or 5: the default falls from `high` to `medium`. You can try several levels, or restore the earlier one explicitly through `output_config.effort` (`outputConfig.effort` in Java and PHP, `OutputConfig.Effort` in C# and Go), by adding this to the Messages API request body:

```json
"output_config": { "effort": "high" }
```